Bucket statuses in Enterprise Frontier Safeguards (beta) describe the state of customer-owned storage, meaning an organization's own Amazon S3 or Google Cloud Storage bucket. The Claude Console uses six of them: **Needs setup**, **Ready**, **Active**, **Failed last check**, **Draining**, and **Deleting**. To read them, open the Data retention page at https://platform.claude.com/data-controls/retention, select **Organization** at the top, and look under **Storage destinations**.